**Q: Claude for Legal, law-student plugin: which commands quiz me?**

A: Several commands in the law-student plugin of Anthropic's Claude for Legal repository are built for drilling, and these three work differently from one another. With `/law-student:socratic-drill`, the plugin asks a question, you answer, and it pushes back on your answer. `/law-student:cold-call-prep` predicts the questions your professor will ask and drills you on them. `/law-student:flashcards` does two jobs: it generates flashcards or drills you on them, Leitner-style, meaning the spaced-review method in which cards are sorted by how well you know them.